"Harness" refers to the developer's code that receives and handles the tool calls emitted by Claude in a Claude API agent. Gating actions, obtaining approval and rendering interface elements are its jobs, because Claude has no knowledge of the application's security boundary, approval policy or UX surface. Its abilities are bounded, however: the shape of each tool call determines what the harness is able to do with it.